**Getting a usable report back from a research worker**

An orchestrator agent that never sees raw web pages depends on what its workers tell it. The Claude Cookbook orchestrator-pattern notebook, built on Claude Managed Agents (beta), therefore instructs each worker to stick to a single sub-question, vary how it phrases queries, and compare facts across sources. The report has to carry the answer together with supporting URLs and quotes, and when no definitive answer turned up it has to say what was found and what is still uncertain. Every run ends with a call to the server-provided `send_to_parent` tool. These instructions make up the `system` prompt of the `search-worker` agent.